**`clear_at_least`: fewer cache invalidations**

`clear_at_least` makes the context editing edit `clear_tool_uses_20250919` clear tool results in larger batches. Set it when a Claude Messages API conversation uses async tools, where slow calls are answered with `status: "running"` and finished later. The edit never removes an async call or any of its results, even after the call has ended. Those results can keep the prompt over an `input_tokens` trigger, which is the default. Each new ordinary result can then cause an older one to be cleared, invalidating the prompt cache every time.